An employment lawyer working in-house asked an assistant to find questionable invoice entries and got back a list built on general billing norms. Half of those norms aren't in her company's agreement with the firm, so she can't raise them with the partner.

The wording of the request solves this in Claude Cowork. The suggested outside counsel review prompt says to flag entries "off-pattern against our billing guidelines." That phrase makes Claude check against the company's own rules, such as its block-billing rule or its staffing rule, and not a textbook version. For Claude to have those rules, she places her outside counsel billing guidelines in the working folder she added in the Claude desktop app, next to the matter budget tracker.